Devin builds a news-briefing bot on the Claude API and has sketched a week of work: code that takes a query from Claude, runs it against the internet, and hands the results back. He planned it this way because the tools he wrote before all needed his own implementation behind them.

Claude's built-in web search tool removes that work. Claude handles the entire search process automatically, and the developer supplies only a simple schema that switches the tool on. In Python:

```python
web_search_schema = {
    "type": "web_search_20250305",
    "name": "web_search",
    "max_uses": 5
}
```

Devin writes no search function. He passes this schema in the `tools` array of his request. His organization must also have enabled the Web Search tool in the settings console at https://platform.claude.com/settings/capabilities before the tool can be used.